**Q: After adding a second Docker Compose host to our Claude Enterprise MCP tunnel, I expected it to renew its own server certificate. Its date hasn't moved. Bug?**

That's expected behavior. In a Docker Compose install on the setup token or "Your own CA" option, only the first host renews, using the daily schedule from setup. Added hosts depend on you to copy each new certificate to them.

Compare the dates by running this on every host, from the install's deployment directory:

```bash
sudo openssl x509 -in data/tls.crt -noout -enddate
```

If the first host shows a newer date than the second, copy the new certificate over before the old one expires, because an expired server certificate makes requests through the tunnel fail.